**Resending a request with `max_tokens: 0`**

`max_tokens: 0` is the setting that keeps a prompt cache through a long wait for an async tool in the Claude Messages API. Take the previous request, meaning the one that Claude answered with the wait call, and send it again before the cache expires with this value:

```json
{"max_tokens": 0}
```

Without it, a wait longer than the cache's lifetime loses the cache. Some requests can't use `max_tokens: 0`, so confirm that yours is eligible.